Your Anthropic account team is the first contact when you set up zero data retention (ZDR) for end customers, meaning your company's own customers, on Amazon Bedrock. Before starting, give the team the list of AWS accounts you intend to use and point out which of them serve Claude Fable. An account that serves Claude Fable must not be opted in until the team has replied. In the same conversation, find out whether your company can offer ZDR and whether terms you accepted in the past already cover it.